Claude Sonnet 4, Claude Opus 4 and Claude Opus 4.1 were each marked as deprecated in the Anthropic Go SDK during 2026. The first two received the mark together in version 1.36.0, released on 2026-04-14. Claude Opus 4.1 was marked separately, in version 1.47.0 on 2026-06-05.